A data engineer named Tomasz tried to bring several shortcuts from his vim setup into Claude Code's prompt editor. He added a three-letter sequence for leaving INSERT mode and another entry meant to trigger a different action. Neither does anything.

Claude Code's `vimInsertModeRemaps` setting accepts a narrow kind of entry. Every key in the object has to be exactly two printable characters, typed one after the other, and the only supported target is `"<Esc>"`. Claude Code ignores entries that don't fit, which explains both failures: one sequence was three characters long, and the other pointed at something besides Escape.

A working version in his `~/.claude/settings.json` looks like this:

```json
{
  "vimInsertModeRemaps": {
    "jj": "<Esc>"
  }
}
```

The mapping applies only when `editorMode` is `"vim"`.